**Doesn't the compose file for Claude's MCP tunnel remember the token once I've started the stack the first time?**

No. The compose file reads `TUNNEL_TOKEN` from the host environment and defines no default, so the export has to be repeated in every fresh shell and after a reboot. Where the value comes from depends on how you installed.

With programmatic access, read it from the data directory inside `mcp-tunnel/`:

```bash
export TUNNEL_TOKEN=$(sudo cat data/tunnel-token)
```

In the manual flow, use the token you copied from the tunnel detail page in the Claude Console:

```bash
export TUNNEL_TOKEN='eyJ...'
```

Both cases apply to Docker Compose deployments of MCP tunnels on Claude Platform, which are in research preview.